Three separate tickets sit in the backlog of an airline's crew-scheduling assistant, one for each output-tuning knob that the code sends to the Claude API. The developer who filed them assumed that each knob would have its own fate and would need its own research.

One ticket is enough. Anthropic's list of API parameter deprecations puts `temperature`, `top_p` and `top_k` in a single entry, with the status "removed in API version `2026-10-21`". The error behavior is shared: on that version, any of the three returns a 400 error. On earlier API versions, the 400 error appears when one is set to a non-default value on Claude 4.7 and later models or Claude Mythos Preview. The recommended replacement is shared too: omit the parameter and use prompting to guide model behavior. The developer merges the tickets and removes all three parameters in one change.